**`hover` accepts references; `mouse_move` does not**

`hover` positions the pointer over something without clicking it, and its `target` can be a coordinate or a referenced element, such as one tagged `[ref_2]` by `read_page`. `mouse_move` relocates the pointer too, but only to a coordinate. Both are pointer members of `browser_toolset_20260801`, the Claude API's browser use tool, and both take an optional `tab_id` that defaults to the active tab. In terms of input shapes, `hover` uses `Target` and `mouse_move` uses `CoordinateTarget`. Your application performs the movement in the browser it runs.